Which model is each of our agents set to? A coworking-space operator's developer answers that by scrolling through screens of full agent records. The `--transform` flag of the `ant` CLI, Anthropic's shell client for the Claude API, trims the output without `jq`:

```sh
ant beta:agents list --transform '{id,name,model}' --format jsonl
```

The flag's value is a GJSON path, an expression that selects fields from JSON. On list endpoints it is evaluated against each item, not the response envelope that wraps them, so this command outputs the `id`, `name` and `model` of every agent. The exception is `--format raw`, where the path applies to the whole page.

Keep an explicit format. At a terminal with no `--format`, list commands open the interactive `explore` view, which ignores `--transform` on lists. Agents are a beta resource, and the `beta:` prefix sends the required header.